**knowledge-synthesis workflow: steps 1 to 3**

The six-step workflow of the knowledge-synthesis skill, in the enterprise-search plugin of Anthropic's knowledge-work-plugins repository, opens with three steps that organize raw search results. Step 1, Deduplicate, merges the same information from different sources. Step 2, Cluster, groups related results by theme or topic. Step 3, Rank, orders both the clusters and the items by their relevance to the query.